**`--dangerously-skip-permissions`, auto mode and catastrophic removals in Claude Code**

`--dangerously-skip-permissions` and auto mode did not remove every permission prompt in Claude Code: the plain form of a catastrophic removal still prompted.

```
rm -rf ~
```

Claude Code 2.1.208, released July 14, 2026, extended that prompt. Catastrophic removals in commands containing `$(…)`, backticks or `<(…)` began prompting in both modes as well, matching the treatment of the plain form.